Marisol runs a small catering business and keeps running into legal paperwork: a supplier contract to read, a question about a rule, an agreement to write for an event client. She already works in Claude and wonders whether one add-on covers all of that.

AI Lawyer, a plugin listed on the Claude marketplace, describes itself as covering these jobs. Its listing names four areas: legal research, contract analysis, agreement drafting and workspace management. Her question about a rule falls under research, the supplier contract under analysis, and the client agreement under drafting. Workspace management concerns the documents, conversations and cases that the plugin handles.

To get it, she opens the listing at claude.com/marketplace/plugins/ai-lawyer and selects "Add to Claude", which opens in a new tab.